**How do I get our developers' Claude Code metrics from Claude apps gateway into CloudWatch or Prometheus?**

Send them through an OpenTelemetry collector. In the example AWS deployment of Claude apps gateway (a working example for customer-managed infrastructure, not a supported production deployment), you set `telemetry.forward_to` to a collector such as the AWS Distro for OpenTelemetry (ADOT) collector. The collector then exports to Amazon CloudWatch, Amazon Managed Service for Prometheus, or any OTLP backend.

Deploy the collector as a separate internal service that the gateway reaches over `https://`. Set `listen.public_url` along with `telemetry.forward_to`. A destination gets metrics only by default, so logs and traces take extra `telemetry` configuration. The gateway relays the data without buffering, aggregating or storing it, so the collector's exporter settings decide where it ends up.